**`bash` and `code_execution` both run code. Why would one be ZDR eligible and the other not?**

They differ in where the work happens and what persists. On the Claude Messages API (`/v1/messages`), `bash` is a client-side tool run in your own environment, and so is `text_editor`. Both are eligible for zero data retention (Legacy ZDR and Enterprise Frontier Safeguards ZDR, the latter in beta) and for HIPAA readiness.

The `code_execution` tool runs in persistent containers, which makes it stateful. Its container data is retained for up to 30 days, and it is eligible for neither ZDR nor HIPAA readiness. Programmatic tool calling is built on the same containers and carries the same ratings and the same 30-day limit.